So that a read Claude finishes itself follows the same platform-specific instructions as a dispatched subagent read would, Claude must check for a provider file first. It lists `${CLAUDE_PLUGIN_ROOT}/providers/` ahead of the first call and, where a folder carries the platform's name, reads all of its files and obeys them throughout. When those files disagree with the general rules about how to word a question, how many calls a conversation takes, or a reply an answer needs, the provider file wins, but the household being read stays fixed. This step is part of alts-brief, in Anthropic's Claude for Financial Advisors plugin.